The finance lead of a small federal office has a fixed appropriation and only eight employees who would use an AI assistant. He worries about two things: a bill that grows past the approved amount, and a vendor that demands a large number of user licenses.

Claude for Government, Anthropic's FedRAMP High offering, is sold in a way that addresses both. Customers buy prepaid usage in fixed increments, and a hard not-to-exceed cap applies. There is no per-seat fee and no seat minimum, so an office of eight does not fall below any user threshold. Anthropic directs buyers to contact sales for pricing, which is the finance lead's next step. Claude Enterprise works differently, at $20 per seat per month (billed annually) plus usage, with a 20 seat minimum.